A ski-rental chain has an app that turns the morning weather report into friendly slope tips for guests. The chain covers every Claude call itself, and guests never see a bill or connect an account. The developer has blocked out two days to register the app for an approval screen that he assumes is mandatory.

He can drop that task. A product that calls Claude with its own organization's credentials needs no Claude Platform OAuth app, and ordinary Claude API authentication covers it. An OAuth app, which is a product's registration with Anthropic, matters when other people approve something with their Claude accounts. Signing in with Claude is one such feature, and Linked billing, where a customer's Claude organization pays for usage, is another. Claude Platform OAuth is in beta and might not be suitable for production use.